**Using an agent as one of its own workers**

Once an agent in Claude Managed Agents (beta) has a `multiagent` block, no other agent can list it as a subagent or in `workflows.predefined_agents`. It can still appear in its own lists, so its workflow runs or its delegation can use it. The stored entry reads back as that agent's `id` and `version`, and what you send is `{"type": "self"}`. This Python value uses `multiagent_20261001`, a type missing from Amazon Bedrock:

```python
multiagent = {
    "type": "multiagent_20261001",
    "workflows": {
        "type": "enabled",
        "predefined_agents": [{"type": "self"}],
    },
}
```